**The `anthropic.test` span**

`anthropic.test` is the name of the span that the Claude API sends when a telemetry destination is tested through `POST /v1/organizations/telemetry_destinations/{destination_id}/test`. Each call produces exactly one such span. It travels with the headers registered for that destination, it is sent once, and the API makes no retry if delivery fails. The endpoint then reports the destination's answer to that single attempt.